An agent saved at `max` effort can still produce a Managed Agents (beta) session that runs at its model's default effort. That happens when the session is created with its own `model` and that value says nothing about effort, since nothing is inherited from the agent's setting. The remedy is to repeat `effort` inside the per-session `model` override.

```typescript
// TypeScript: `model` inside an agent_with_overrides object
const withoutEffort = { id: "claude-opus-5-6" };                 // model's default effort
const withEffort = { id: "claude-opus-5-6", effort: "max" };     // session runs at max
```